**Two heavy jobs at a transit consultancy**

A transit-planning consultancy has two demanding projects and assumes both need the same Claude model. The first investigates ridership trends over many research steps and must end in a finished spreadsheet and deck. The second restructures the firm's large routing codebase and operates an old desktop scheduling program.

The first resembles the example use cases for Claude Fable 5.2: agent sessions that run for hours, multistep deep research, and analysis carried through to a finished document, spreadsheet or deck.

The second resembles those for Claude Opus 5.6: multihour autonomous coding agents, large-scale refactoring, complex systems engineering, vision-heavy workflows and computer use.

The developer therefore begins testing the research agent on `claude-fable-5-2` and the refactoring and desktop work on `claude-opus-5-6`, treating both as starting points that the firm's own benchmark tests confirm.